**Limits of the standard tier for Claude API images**

The standard tier sets the image limits for every Claude model that is not Claude 4.7 or later. It caps the long edge at 1568 px and the cost at 1568 visual tokens per image, with cost calculated as `ceil(width / 28) * ceil(height / 28)`. Although the two numbers are equal, they are separate tests. A 1280x720 image costs 46 × 26 = 1196 visual tokens and passes both, so the Claude API processes it without resizing.